A developer who wants one short overview of Zoom's Rivet JavaScript package, `@zoom/rivet`, needs to know where its docs live, which modules it contains, how its main calls are shaped and which sample repositories to check against. The partner-built Zoom plugin for Claude gathers these four things in a single file. That file sits among the references of the plugin's rivet-sdk skill in anthropics/knowledge-work-plugins on GitHub, and its title is the Rivet Reference Map.